Before starting a guided setup, a freelance developer wants to know which parts he will have to do himself and what happens if something breaks halfway. His aim is to link Claude to a private MCP server.

The `/create-docker-mcp-tunnel` command, from the mcp-tunnels plugin, divides the work in two. Claude runs the local commands on his machine. He performs the actions in the Claude Console that only the user can do: creating the tunnel and uploading the CA (certificate authority) certificate.

The command tells Claude to be a careful operator, which means explaining each step briefly, running the commands, checking the output, and stopping with a clear diagnosis if something fails. Its frontmatter lists the tools it allows:

```
allowed-tools: [Bash, Read, Write, Edit, AskUserQuestion]
```